`permission_error` is the error type that accompanies HTTP 403 on the Claude API. Its first listed cause concerns the credential's context: the organization or workspace that the credential belongs to is not allowed to perform the requested operation. The error is not retryable, so sending the same call again does not help. The remedy is to open the Console and review the organization's access and workspace settings.